**Do numeric environment variables in Claude Code need plain digits?**

*I always assumed a timeout or token budget had to be typed out in full, zeros and all. A colleague wrote `64_000` in ours. Is that going to break?*

On Claude Code 2.1.211 or later it won't. That release, dated July 15, 2026, updated integer environment variables to accept two more spellings: scientific notation, such as `1e6`, and digit separators, such as `64_000`. The change covered the integer variables used for timeouts, token budgets and retry counts. Your colleague's value is a valid way to write sixty-four thousand, and `1e6` is a valid way to write one million. Run `claude --version` to confirm that the machine has 2.1.211 or newer.